An engineering consultancy runs a drawing-review agent on a setup far from the defaults: its own sandbox container, plus a separate database account for schema changes. The developer wonders whether the ordinary update checklist is enough.

It isn't. The upgrade guide for self-hosted Claude Managed Agents has extra "Customized deployments" steps, and the triggers depend on the platform. On Kubernetes, follow them if the deployment uses the egress gateway, its own sandbox image, the Files API, or a separate database role for migrations. On Docker Compose, follow them if the deployment uses agent identity or a separate database role for migrations.

The consultancy runs on Kubernetes and matches two triggers, the custom sandbox image and the separate migration role. Any single match is enough. These steps come up while preparing the new release, before the maintenance window.